**Incident Procedure (Red Team Access)**

Incident Procedure is a Red Team Access requirement in Anthropic's Cyber Verification Program. It obliges the customer to maintain a documented procedure for suspected compromise or misuse of the grant, and that procedure must cover credential revocation and seat suspension. For government entities, a FISMA Authority to Operate with an annual independent Inspector General assessment against NIST SP 800-53, or an equivalent national scheme, satisfies this requirement.